**How Claude Code 2.1.247 treats control and invisible characters**

Control and invisible characters are handled more strictly in two places as of Claude Code 2.1.247. In rendered markdown, a link target that contains a control character or starts with an invisible character is shown as plain text instead of a terminal hyperlink, and so is one pointing at a network or automounter path. For plugins, names with such characters are refused, while text supplied by a marketplace is escape-safe in the output of `claude plugin` and `/plugin`. The changelog calls the plugin changes plugin marketplace hardening.